**Setting up interpreters or polls for a Zoom Events session**

When a session in Zoom Events needs interpreters, a PUT to `/zoom_events/events/{eventId}/sessions/{sessionId}/interpreters` creates or updates them through `updateSessionInterpreters`, and a GET there lists them through `getSessionInterpreterList`. Polls work alike at `/zoom_events/events/{eventId}/sessions/{sessionId}/polls`, where PUT is `updateSessionPolls` and GET is `getSessionPolls`. The Zoom plugin for Claude's inventory of the Zoom Events API shows PUT as the write method for both, covering creation as well as updates.